**Hook chaining via state**

Hook chaining via state is a pattern in the advanced reference of plugin-dev's hook-development skill that lets Claude Code hooks share data through a temporary file. The first hook writes a risk level to `/tmp/hook-state-$$`. The second reads it, falling back to "unknown", and on "high" prints a message to stderr and exits 2. The reference warns that the pattern works only for sequential hook events, such as PreToolUse then PostToolUse, and not for parallel hooks.

```bash
# Hook 2: Use saved state
#!/bin/bash
risk_level=$(cat /tmp/hook-state-$$ 2>/dev/null || echo "unknown")

if [ "$risk_level" = "high" ]; then
  echo "High risk operation detected" >&2
  exit 2
fi
```